Switching tasks while waiting on a build, a test run or a review has always been possible, but the context switch is tiring enough that few engineers choose it, so most handle a single task at a time. The AI-native alternative has the engineer orchestrate, steer and review several streams together, and later build and monitor loops. Running parallel sessions in Claude Code, one task and one Git worktree per session, is what produces that shift.